`slab-manifest/` is a prefix whose objects keep building up in an Amazon S3 bucket used as customer-owned storage for Enterprise Frontier Safeguards (EFS, in beta). Anthropic's software never deletes anything under it, and the lifecycle rules in the setup files don't delete those objects either. Leave them where they are for as long as a workspace uses the bucket.